**When the tres-asc845-swap-reprice-skill applies**

The tres-asc845-swap-reprice-skill in the TRES Finance plugin for Claude Code is meant for a few situations. One is a swaps or trade clearing account that shows a non-zero residual after month-end. Another is a user who wants ASC 845 applied to a population of swap transactions. It is also meant to trigger when a user mentions "setBatchUseCounterpartyFiatValue", "counterparty fiat value", "swap repricing", "clearing account net to zero" or "equal value exchange".